The math-olympiad skill in Anthropic's anthropics/claude-plugins-official repository picks its approach by problem type. For an AIME numeric answer it uses best-of-N (several attempts) followed by a majority vote, with an answer check only. For an olympiad proof from the IMO, Putnam or USAMO it runs the full workflow with 5-pass adversarial verification. The request "Is this proof correct?" skips to verification, which is step 4, with adversarial plus spec-gaming checks. The request "Simplify this proof" skips to presentation, which is step 8.